**Q: If the closing-checklist skill already ingests every diligence finding, isn't reading the deal-team summary redundant?**

No. In Anthropic's corporate-legal plugin (claude-for-legal repository), `deal-team-summary` is the exec-tier brief that aggregates extraction findings, and it sometimes surfaces a closing-action item that a mechanical read of the individual extraction memos would miss. The closing-checklist skill gives two examples: a §280G cleansing vote rolled up across multiple employment agreements, and a composite consent package. For that reason Mode 2, the skill's diligence-ingest mode, reads the latest `deal-team-summary` in the deal folder and reconciles its closing-action items against the checklist. Anything the summary flags as needing pre-closing action that is not yet on the checklist gets appended.